**Q: I thought that approving an app for computer use in the Claude Code CLI always gave Claude full control of it. So why is my browser treated as look-but-don't-touch?**

Approval doesn't give the same access everywhere. With computer use, the macOS feature that lets Claude see your screen and operate apps, Claude's level of control depends on the app's category:

- **View only:** browsers and trading platforms
- **Click only:** terminals and IDEs
- **Full access:** most other apps

Your browser falls in the view-only group even after you choose **Allow for this session**. For browser work, Claude uses Claude in Chrome if you have it set up, ahead of computer use. Shell commands likewise go through Bash first, since Claude picks the most precise tool available before screen control.